The Linkly connector for Claude contains three tools that fall outside its link, analytics, domain and webhook groups. They are `list_workspaces`, `ping` and `test_authentication`. The connector ties Claude to Linkly, a link-management and analytics platform, where the user signs in via OAuth and works within an authenticated Linkly workspace.